**Q: Our chat app lets people go back and fix a typo in something they sent five messages ago. I figured that's harmless, since it's only text. Any catch with Claude Fable 5.2?**

There is one, and it goes by the name preserved thinking. When you build with Claude Fable 5.2 (`claude-fable-5-2`), editing earlier turns of a conversation invalidates thinking blocks, the blocks that hold the model's thinking. Changing a message from five turns back is an edit to an earlier turn, so plan the feature with that invalidation in mind.

You can't avoid the issue by disabling thinking. Adaptive thinking, where the model decides how much to think, is the only thinking mode on Claude Fable 5.2, and it's always on. Leave earlier turns unedited wherever you want the thinking blocks to stay valid.